Changes that cost no quality ship before changes that trade intelligence for money, even when the tradeoff promises the bigger saving on a Claude API bill. A project that shortlists lower effort, a cheaper model and prompt caching therefore turns on caching first, adjusts effort second and evaluates the model swap third. Estimated savings still matter, since they determine what makes the shortlist and which items deserve eval spend. This is the fixed lever sequence: free wins, then effort and budgets, then model.